**Worked example: how the Claude API's browser rules apply to four requests**

The Claude API has two rules for browser traffic. The header rule says that a request sent directly from a browser, which is a cross-origin (CORS) request, is accepted only with `anthropic-dangerous-direct-browser-access: true`. The block says that some organization and workspace settings refuse browser requests even with that header. Both rules apply solely to requests that include an `Origin` header. Each request below carries a valid credential.

**Request A** comes from a server-side HTTP client with no `Origin` header, which is normal for such clients. Neither rule applies to it.

**Request B** comes from a webpage and lacks the browser-access header. The browser has added `Origin`, so the header rule applies, and the API doesn't accept the request.

**Request C** comes from a webpage that uses the TypeScript SDK with `dangerouslyAllowBrowser` set to `true`, and no blocking setting is in effect. The SDK sends the required header:

```
anthropic-dangerous-direct-browser-access: true
```

The request meets the header rule, and the block isn't in play.

**Request D** is identical to C, except that a blocking setting covers the organization or workspace. Legacy zero data retention (Legacy ZDR) and HIPAA readiness are examples of such settings. The API answers with a 401 `authentication_error` whose message starts with `CORS requests are not allowed for this Organization`. The credential is still valid despite the 401 status, and no Claude Console setting overrides the block.